**Once I enable cache diagnostics on the Claude API, what data stays behind, and how does that square with ZDR?**

Only a fingerprint stays behind. It consists of cryptographic hashes and token-count estimates and never holds raw prompt content. Your prompts and Claude's outputs are not stored. The fingerprint is kept briefly so the next request can be compared with it, is scoped to your organization and workspace, and is used for no other purpose. For zero data retention (ZDR), the feature's eligibility is qualified rather than unconditional, and restrictions apply to Covered Models. Storage happens only for requests that include the `diagnostics` object; when a request omits it, the API stores no fingerprint.